Five minutes was the TTL, or time to live, that Claude Code 0.2.74 set when it began refreshing dynamically generated API keys. Performing writes and running bash commands became available to the Task tool in that version too. The key refresh in Anthropic's terminal coding tool works via `apiKeyHelper`.